**Q: When I disclose AI help on a document, can I just write "an AI assistant"? And what if I used more than one?**

Name the tool. An AI diligence statement, which is the note acknowledging AI's role in your work and your responsibility for the output, should identify the model or platform you used. Writing "Claude" gives the reader more information than writing "an AI assistant." If several tools were involved, the statement should say so. Someone who drafted with Claude and edited with a different AI tool would mention both in the statement, since naming only Claude would leave part of the AI use undisclosed.